Daksh Gupta, co-founder and CEO of the AI code review company Greptile, held a technical intuition that shaped the company's choice of the Claude Agent SDK: that models and agent harnesses, the orchestration layers around them, are tightly linked. Anthropic's case study quotes him: "It was clear to us that models and harnesses would be coupled, and the models were the best." He added, "That was a really big advantage for the Anthropic SDK."